**GitHub file copies after an export or an organization ID change**

A Cowork project's GitHub file copies come along when you export your work, and also when your organization changes the organization ID that it sets for Claude Desktop. In the new place they are ordinary files, and Claude Desktop doesn't ask GitHub about them. For newer versions there, add the repository again; the fresh files come beside the earlier copies. Projects hold such copies only in organizations that deploy Claude Desktop with their own model provider and have set up the GitHub connector.